**I assumed raw frames from Zoom always arrive upright, so I can display them as they come. Is that safe?**

It isn't. Raw video streams from the Zoom Windows Meeting SDK may be rotated. Each `YUVRawDataI420` frame reports its orientation through `GetRotation()`, which returns 0, 90, 180 or 270 degrees. Zero is normal orientation, and any other value means the frame has to be rotated before it is displayed or processed. The Zoom plugin's raw video capture guide sketches the check, where `SaveFrame` and `RotateFrame` stand for the application's saving and rotating steps:

```cpp
int rotation = data->GetRotation();  // 0, 90, 180, or 270

if (rotation == 0) {
    SaveFrame(data);
} else {
    RotateFrame(data, rotation);
    SaveFrame(data);
}
```